**"It broke this morning" isn't enough**

A game studio has admins in Seoul and Montreal. Hye-jin wants to tell Anthropic that Claude's request to the build system failed "this morning," which means a different hour to each office.

The build system is connected through Claude Tag's **Federated agent access**, which links Claude to a gateway, AWS role, Google Cloud identity, or authorization server. When no troubleshooting entry fixes a failure, the report to your Anthropic account team should give the time of the failing request, with the time zone.

The time matters because Anthropic's logs record why a token was refused or not issued, and the time and the connection name are enough to find the entry. Hye-jin writes "09:42 Korea Standard Time" with the date, names the connection, and doesn't send the token, which should never be included.